For organizations with a finite retention period, the Compliance API may hold back part of a local session transcript. If a request re-sent earlier turns as history and those turns cannot be dated against the child organization's data-retention period, Retrieve local session messages withholds them, while leaving alone the new user input that follows the request's last assistant turn. The transcript records the omission with an endpoint-generated message whose `provenance.type` is `synthetic_marker`.